**In Python, is `cache_miss_reason` being `None` the same as "no problem found" in Claude's cache diagnostics?**

No. A `None` there means the comparison is still pending. Cache diagnostics compares consecutive Claude API requests to explain prompt cache misses, and its result needs three branches in the Python SDK. Here `r2` is the response to a request that passed the previous response's `id` as `previous_message_id`:

```python
diagnostics = r2.diagnostics
if diagnostics is None:
    print("No divergence detected.")
elif diagnostics.cache_miss_reason is None:
    print("Comparison still pending.")
else:
    print(f"cache_miss_reason: {diagnostics.cache_miss_reason.type}")
```

The no-divergence case is the first branch, where `diagnostics` itself is `None` on such a turn. When a reason is attached, `diagnostics.cache_miss_reason.type` names it.